The `org_sso_seat_tier_mappings_updated` activity appears in the Claude Compliance API feed (`GET /v1/compliance/activities`) when an organization's SSO seat tier mappings were updated. A mapping links an identity provider group to a seat tier. The activity carries two arrays of objects: `current_mappings` lists the mappings as they stand after the change, and `previous_mappings` lists them as they stood before it. Both arrays are optional, and either one can be null.